**Upgrade decision guide: what Claude Code removed, deprecated or changed from 2.0.25 to 2.0.32**

This guide covers upgrades of Claude Code, Anthropic's agentic coding tool, across releases that took features away or altered defaults.

**Does your code use the legacy SDK entrypoint?** Version 2.0.25 removed it. Anthropic told users to migrate to `@anthropic-ai/claude-agent-sdk` for future SDK updates. SDK users also gained a `--max-budget-usd` flag in 2.0.28.

**Do you use output styles?** Their status changed twice. Version 2.0.30 deprecated them, asked users to review the options in `/output-style`, and named five replacements: `--system-prompt-file`, `--system-prompt`, `--append-system-prompt`, CLAUDE.md and plugins. Version 2.0.32 then un-deprecated output styles based on community feedback, so the deprecation no longer applied from that release.

**Do you keep custom slash commands, subagents or output styles in paths listed in .gitignore?** From 2.0.28, discovery of those three kinds of customization no longer respects .gitignore.

**Did you set up a custom ripgrep configuration?** Support for it was removed in 2.0.30. The removal resolved an issue in which Search returned no results and config discovery failed.

**Are you on macOS and seeing API key errors?** When the keychain is locked, 2.0.30 added a hint to run this command:

```bash
security unlock-keychain
```

Of these changes, the SDK entrypoint and custom ripgrep configuration were removals, while the output styles deprecation was reversed.